# Decision Guide: What an MCP Client Does With Each `stop_reason`

When a Model Context Protocol (MCP) client sends a conversation to Claude through the Messages API, the response includes `stop_reason`, which states why Claude stopped. The TypeScript client in the "Build an MCP client" tutorial (2026-07-28) branches on it four ways.

| `stop_reason` | Meaning | What the client does |
|---|---|---|
| `tool_use` | Claude wants to call tools | Runs them and loops again, up to `MAX_TOOL_TURNS` rounds |
| `max_tokens` | The reply was cut off | Shows the partial text, labels it incomplete, and leaves it out of the conversation |
| `refusal` | Claude declined to answer | Tells the user and removes the query from the conversation |
| Anything else, usually `end_turn` | The reply is treated as complete | Ends the loop |

**Is the value `refusal`?** The client checks this first. It rolls the history back and reports `[The model declined to answer; the query is not kept in history]`.

**Is it `max_tokens`?** The text received so far still reaches the user, followed by `[Reply cut off at the max_tokens limit]`. The truncated reply is never stored.

**Is it `tool_use`?** The client continues unless the round limit is used up, in which case it stops with a note:

```typescript
if (turn === MAX_TOOL_TURNS) {
  finalText.push(`[Stopped after ${MAX_TOOL_TURNS} tool-use turns]`);
  break;
}
```

**Is it none of the three?** The client does not test for `end_turn` by name. Any remaining value counts as a finished reply.

A client that skips these branches can mislead its user, because a refused or truncated reply could then look like an empty answer.